Ingrid operates a Claude Code self-hosted runner that handles one session at a time. Her large monorepo lives on a separate fast disk, so she planned to point a symlink at it from the runner's base folder.

That workaround doesn't fit, because a repository's path under the base folder can't be a symbolic link. Claude Code 2.1.328 (November 19, 2026) also changed runners at `--capacity 1` to refuse a session earlier when the path of a repository it pushes to is a symbolic link.

The same release added the option she needs, `--repository-folder`. It names the folder that sessions use for a repository at `--capacity 1`, in place of its path under the base folder. Ingrid drops the symlink, keeps the runner at `--capacity 1`, and names the monorepo's folder on the fast disk with `--repository-folder`.